**Q: How many tools does the Retool plugin for Claude have? What do they cover?**

The Retool plugin's Claude marketplace listing names 23 tools, and every name begins with the prefix `retool_`. They cover eight areas of Retool: resources, apps, workflows, users, user invites, folders, environments and the organization. User invites have the most tools, with six, and resources have four. Apps and workflows have three each. Users, folders and environments have two each, and the organization has one, `retool_get_organization`. Other examples include `retool_list_apps`, `retool_get_workflow` and `retool_create_user_invite`.